The Claude Code Security Reviewer GitHub Action (anthropics/claude-code-security-review) is installed by following the Quick Start guide in its README, and it handles all dependencies automatically. The guide has you add this to `.github/workflows/security.yml`:

```yaml
name: Security Review

permissions:
  pull-requests: write  # Needed for leaving PR comments
  contents: read

on:
  pull_request:

jobs:
  security:
    runs-on: ubuntu-latest
    steps:
      - uses: actions/checkout@v4
        with:
          ref: ${{ github.event.pull_request.head.sha || github.sha }}
          fetch-depth: 2
      
      - uses: anthropics/claude-code-security-review@main
        with:
          comment-pr: true
          claude-api-key: ${{ secrets.CLAUDE_API_KEY }}
```

The action is not hardened against prompt injection attacks and should only be used on trusted PRs. The README recommends the Claude Security plugin's GitHub Action instead of this one.